**Agent SDK versions required per model**

In the Agent SDK, you clear the error `"thinking.type.enabled" is not supported for this model` by upgrading the SDK package instead of running `claude update`. The minimum versions are:

- Opus 4.8: TypeScript SDK v0.3.154 or later, Python SDK v0.2.88 or later
- Sonnet 5: TypeScript SDK v0.3.197 or later
- Opus 5: TypeScript SDK v0.3.219 or later
- Opus 5.5: TypeScript SDK v0.3.280 or later
- Sonnet 5.5: TypeScript SDK v0.3.284 or later